**`allowed_tools=["WebSearch", "Read"]` in `ClaudeAgentOptions`**

This setting of the Claude Agent SDK for Python enables two abilities in one agent: `WebSearch` searches the web, and `Read` analyzes images and documents. The Claude Cookbook research agent, which runs on `claude-opus-5-5`, uses them in sequence on a `ClaudeSDKClient` named `research_agent`. Its first query has the agent analyze a PNG chart with `Read`:

```python
await research_agent.query("Analyze the chart in research_agent/projects_claude.png")
```

A follow-up query in the same conversation then asks the agent to search the web for recent news or data that validates the chart's findings or gives them context.